# Worked example: completing a prompt argument in MCP 2026-07-28

A user of a Model Context Protocol (MCP) client has picked a prompt called `code_review` and typed `py` into its `language` argument. The client asks the server for suggestions with a `completion/complete` request, following the 2026-07-28 schema.

**Step 1: point at the prompt.** The request's `ref` parameter holds a `PromptReference`, the type that identifies a prompt. It needs `type: "ref/prompt"` and a `name` string, and it can also carry a `title` string, which this request omits.

```json
{
  "jsonrpc": "2.0",
  "id": "completion-example",
  "method": "completion/complete",
  "params": {
    "_meta": {
      "io.modelcontextprotocol/protocolVersion": "2026-07-28",
      "io.modelcontextprotocol/clientInfo": { "name": "ExampleClient", "version": "1.0.0" },
      "io.modelcontextprotocol/clientCapabilities": {}
    },
    "ref": { "type": "ref/prompt", "name": "code_review" },
    "argument": { "name": "language", "value": "py" }
  }
}
```

**Step 2: read the result.** The server replies with a `CompleteResult`:

```json
{"resultType": "complete", "completion": {"values": ["python", "pytorch", "pyside"], "total": 10, "hasMore": true}}
```

The client looks at `resultType` to learn how to parse the object. Every server that implements protocol version 2026-07-28 MUST send this field. Had the reply come from a server on an earlier protocol version, the field would be missing, and the client MUST then read it as `"complete"`.

Three strings arrived, yet `total` says 10. Nothing is wrong here, since the optional `total` gives the number of options available, and that number can exceed the number of values sent.

**Step 3: compare a single match.** When the user types `fla` into the `framework` argument and only one option fits, the result covers everything:

```json
{"resultType": "complete", "completion": {"values": ["flask"], "total": 1, "hasMore": false}}
```